**Q: My computer use agent clicks something, assumes it worked, and barrels on to the next step. Can I make it check?**

Yes, through the prompt. An agent built on the Claude API's computer use tool (screenshot, mouse and keyboard control of a desktop) can sometimes treat an action as successful without explicitly looking at the result. Ask for verification after every step with an instruction like this one:

```text
After each step, take a screenshot and carefully evaluate if you have achieved the right outcome. State in one sentence what the screenshot shows and whether the step succeeded. If it didn't, try again. Only when you confirm a step was executed correctly should you move on to the next one.
```

That wording asks for four things: a fresh screenshot, a one-sentence verdict, a retry after a failure, and confirmation before continuing.